# Retiring a service account that operates a Linked billing app

Before you retire a service account in your Claude organization, check whether it is the operator of an OAuth app that uses Linked billing. In this beta Claude API feature, customers pay for your product's Claude usage through their own Claude organization, and the operator is the only account that can bill them. It does so with its own credential or through a customer's own access token.

**Select a replacement instead of archiving the current operator.** An archive stops all billing as the app until a new operator is in place, and every customer must then be unlinked and link again. A change is narrower, and its cost depends on how you bill.

**If you bill only with the operator's credential:** Requests as the earlier account stop billing shortly after the change. Requests as the new operator can still bill your linked customers, and those customers need to do nothing.

**If you use some customers' access tokens:** The tokens that you hold also stop billing shortly after the change. Each customer whose tokens you use must link again. Requests as the new operator can still bill linked customers in the meantime.

**If you turned off operator-only authentication:** Only customers' own access tokens can bill in this configuration. The new operator's requests can't bill linked customers, and the tokens you hold stop billing, so billing a customer depends on linking them again.

Two requirements apply in all three cases. The back end must authenticate as the new service account, and that account must be a member of the app's default workspace, the workspace where requests with customers' own access tokens run.